Canva autofill populates a brand template's variable fields and creates a new design. The API reference in the canva-creator skill of Anthropic's small-business plugin lists it as Enterprise-only and shows this request:

```
POST /autofills
{
  "brand_template_id": "<template_id>",
  "title": "Summer Sale — Post 1",
  "data": {
    "Headline": { "type": "text", "text": "Summer Sale: 30% off candles" },
    "ProductImage": { "type": "image", "asset_id": "<uploaded_asset_id>" }
  }
}
```

The response is a queued job. The caller polls `GET /autofills/{job_id}` until `status == "success"` and then reads `result.design.id`, the ID used for export.